A software agency ships one restaurant-reservation bot to many clients, and each client runs it under its own organization. Since every deployment sends an identical long prompt, the agency hopes that one client's traffic will make it cheaper for the rest.

Claude's prompt caching, which stores a prompt prefix marked with `cache_control` for cheaper reuse, is never shared across organizations. Each client writes and reads its own entries. Inside one organization, the boundary depends on the platform:

| Platform | Cache isolated per |
|---|---|
| Claude API | workspace |
| Claude Platform on AWS | workspace |
| Microsoft Foundry | workspace |
| Amazon Bedrock | organization |
| Google Cloud | organization |

The agency should estimate caching costs client by client. For a client on the Claude API, Claude Platform on AWS or Microsoft Foundry, it should go one level further, because two workspaces in the same organization also keep separate entries.